Shrinking the time range is one way to deal with a polling window that may spill past a single page, and continuing through the same window is the other. Continuing means taking `last_id` from each response and supplying it as `after_id` in the request that follows. In Anthropic's Compliance API Activity Feed, the field that prompts this choice is `has_more`: `true` says more pages might remain, and `false` ends the paging.